Weeks after deployment, a school district's technology coordinator notices that web search still works in the Claude Office add-in, although he wrote a rule to turn it off. No error appeared in the add-in. He does remember skipping some messages when the manifest was built.

Those messages may have been his only notice. The add-in reports two kinds of problems in `access_policies`, its JSON list of allow and deny statements: unknown action slugs (feature names) and a value it can't parse. A statement that fails the grammar, for instance through a bad `effect`, is dropped silently. Only the build-time check in the `claude-for-msft-365-install` plugin catches it, by printing a warning.

He should rebuild, fix every warning, and ship again. A valid statement for his goal is:

```json
[{ "effect": "deny", "action": "web_search" }]
```

Any grammar warning left unfixed means a rule that quietly never applies.